Priyanka runs IT security for a hospital network on a Claude Enterprise plan. A developer asks whether a script that Claude launches on his laptop could open the files in his shared drive. She assumed it ran with reduced rights.

By default it does not. Programs that Claude Code starts on a developer's computer can reach the same files and services that the developer can reach. Three groups of programs fall under this default:

* shell commands that Claude runs
* hooks and local MCP servers, including ones that arrive with a plugin
* programs that a mod starts

If the developer's account can read the shared drive, so can these programs. To narrow what runs and which hosts shell commands connect to, Priyanka sets restrictions in Claude Code's managed settings, such as permission rules and required Bash sandboxing.